**Nayid Orozco on the reaction that stuck with him**

Nayid Orozco is AI Solutions and Delivery Manager at Prosper Global, a global humanitarian organization that piloted Claude. In the Claude customer story on Prosper Global, he recalled a colleague in monitoring, evaluation, and learning (MEL) saying their biggest worry was that Claude might go away after the pilot. Orozco commented: "When the loudest complaint is fear of losing the tool, that tells you something about how embedded it had become."